Turning Red Team Access capability into a product is not possible without a formal review of that productization, and the organization building it is also bound by whatever extra requirements Anthropic delivers in writing. Because Red Team Access sits above the Defense Access tier, such a product counts as an Offensive Constrained Offering, and the extra written terms depend on the product in question. The rule comes from the Anthropic Cyber Defender Program Requirements (version 1.0, effective November 16, 2026), which apply to organizations approved for constrained products or managed services through the Cyber Verification Program.